**Q: Local vs. remote MCP server in a Claude plugin: do I have to pick one? Any difference for users?**

You don't have to pick. A Claude plugin can reference remote MCP servers and local ones, and it can include several of each kind. The difference is where they work. A remote server reaches users on every surface: chat on web, desktop, and mobile, Cowork, and Claude Code. A local server is narrower. It runs in Claude Code, and in a Cowork session that runs on the user's own computer in the desktop app, but it doesn't run in chat. That gap is the reason most plugins reference remote servers.